A systems administrator on an Enterprise plan discovers that developers have been pointing Claude Desktop at production machines and home servers. She wants remote Claude Code work limited to the development fleet, and a reminder in the team chat lasted about a week.

The managed setting `sshHostAllowlist` enforces the limit. It restricts SSH sessions, in which Claude Code runs on a remote machine with the desktop app as the interface, to hosts whose resolved hostname matches one of the patterns in the list.

The key is read from managed settings only, so project and user settings can't supply it. Desktop reads it on the local machine, not on the remote host. If her organization uses server-managed settings, she must set the same list in both places: there and in the managed settings on the computer.